After six hours of work, a subtitle-translation agent's home-made "prompt size" gauge reads 4K tokens. Its developer, who uses the Claude Python SDK with prompt caching turned on, fears that most of the film's dialogue has fallen out of the conversation.

The gauge is reading the wrong number. In a Claude API response, `usage.input_tokens` is only the uncached remainder of the prompt, the part processed at full price. An agent that has run for hours and shows 4K there had the rest served from cache. The full prompt size is the sum of three fields:

```python
usage = response.usage
prompt_size = (
    usage.input_tokens
    + usage.cache_creation_input_tokens
    + usage.cache_read_input_tokens
)
```

Here `cache_creation_input_tokens` counts tokens written to cache on this request, and `cache_read_input_tokens` counts tokens served from it. The gauge should display the sum and never the single field.